**Keeping law firm reviews consistent across a legal team**

When legal ops and in-house owners both review outside law firms, they need common billing guidelines, common variance thresholds and one format for talking points if each firm is to get the same treatment. In Claude Cowork, all three travel inside a skill that one person makes from a working review and then shares with teammates. In the outside counsel workflow, that custom skill is called `/counsel-spend-review`.